StudyFetch's learning platform uses Claude for what Anthropic's case study calls content processing. It analyzes and summarizes lectures, textbooks and course materials. It also generates comprehensive study guides and notes, and it creates personalized practice tests based on course content. The case study reports that, with Claude, StudyFetch processed and analyzed thousands of lectures and course materials daily.